`maxTokens` (Java and PHP) and `MaxTokens` (C# and Go) are the SDK names for the Claude API's `max_tokens`, the ceiling on a request's output. With adaptive thinking on Claude 4.6 and later models or Claude Mythos Preview, where Claude chooses how much to reason, that ceiling has to hold both the thinking and the response text. If a response comes back with `stop_reason: "max_tokens"`, either increase the limit or reduce the effort level, the setting that guides thinking depth. Both controls in the Python SDK, with example values:

```python
max_tokens=16000,
thinking={"type": "adaptive"},
output_config={"effort": "high"},
```